A wine-pairing app on the Claude API sends its cellar-lookup tools, a long sommelier brief and the diner's chat with every request. Its developer assumes that any edit to a request throws away everything prompt caching has stored.

The cache has three tiers in a fixed order: tools, then system, then messages. A change invalidates its own tier and those below it, while earlier tiers stay cached. Rewording the sommelier brief in the system prompt keeps the tools cache and loses system and messages. Changing message content costs only the messages tier. Altering the tool definitions hits the first tier and takes all three down, as does switching the model.

The cost of `thinking` or `effort` changes varies by model. They always invalidate messages, and on models that render the thinking configuration ahead of tools and system they invalidate those tiers as well.